`WithRawResponse.StreamStreaming` is how C# code opens the server-sent event (SSE) stream of a Claude Managed Agents session, through the beta methods under `client.Beta`. Awaiting it connects right away, so the call belongs before the user message is sent:

```csharp
using var stream = await client.Beta.Sessions.Events.WithRawResponse.StreamStreaming(session.ID);
// now send the user message
```

Order matters because a stream delivers only events that happen after it opens. The plain `StreamStreaming` method, called without `WithRawResponse`, does not connect until the code begins reading from it.